# Where a Claude Code session runs decides which claude.ai tools it has

Several of Claude Code's built-in tools reach into claude.ai, and each has its own availability conditions.

The two connector tools have the narrowest reach. `SearchMcpRegistry` looks up claude.ai connectors by keyword, and `SuggestConnectors` takes those search results and suggests connectors from them. Both work in cloud sessions only.

Four tools for plugins and skills are available more widely. `SearchPlugins` searches your claude.ai plugin catalog, and `SearchSkills` searches claude.ai skills. Their companions display cards: `SuggestPluginInstall` shows suggested plugins you can add, and `SuggestSkills` shows claude.ai skills you can add. All four share the conditions of `ListPlugins`, the tool that lists the plugins enabled for your claude.ai account. They need a cloud session or the desktop app, and third-party providers don't have them.

`SendUserFile` accepts a third setting. It delivers a file from the session to the Claude app, for example a generated report, diagram, or screenshot, with an optional caption. It requires the desktop app, Remote Control, or a cloud session. Files sent with Remote Control or from a cloud session pass through Anthropic-hosted infrastructure. On third-party providers the tool is off in most sessions.

`ShareOnboardingGuide` depends on your plan. It is available to claude.ai subscribers on Team and Enterprise plans. The `/team-onboarding` command calls it once the guide is written, and the tool uploads `ONBOARDING.md` and returns a share link that teammates can open in Claude Code.

| Tools | Condition |
| :- | :- |
| `SearchMcpRegistry`, `SuggestConnectors` | Cloud session |
| `SearchPlugins`, `SearchSkills`, `SuggestPluginInstall`, `SuggestSkills` | Cloud session or desktop app |
| `SendUserFile` | Desktop app, Remote Control, or cloud session |
| `ShareOnboardingGuide` | Team or Enterprise plan |